**What goes in a file host request**

A file host request asks Anthropic to approve the hosts for a Claude connector's file transfers, which use an experimental MCP extension. It lists the full name of each host that Claude sends files to or gets files from, with a limit of 50 across all regions. The MCP server's host belongs on the list if files go through the server. Where the storage generates host names, the developer enters a wildcard, such as `*.downloads.example.com`.